The Claude Enterprise Analytics API splits its project listings by kind of claude.ai project. Classic projects come from Get Chat Project Usage, and projects in the new projects experience come from this endpoint:

```
GET /v1/organizations/analytics/projects
```

In both, the project's ID is in `project_id`, which can then be used with the beta project tag endpoints. Either call needs the Analytics API turned on and the `read:analytics` scope.